**`unauthorized_client` and `invalid_grant` after an operator service account change**

The operator service account is the only account that can bill a Linked billing app's customers. Once it is changed or archived, `auth.claude.com` answers token refreshes as follows:

| Token | After a change | After an archive |
| --- | --- | --- |
| Working | `unauthorized_client` | `unauthorized_client` |
| Already revoked or expired | `invalid_grant` | Either error |

Every refresh of a working token is refused. Linked billing is part of Claude Platform OAuth, which is a Beta Service.